**Q: Does the Darwinbox plugin for Claude list anything for expenses, goals or looking up employees?**

It lists tools for all three. In the Claude marketplace listing for Darwinbox's MCP server, two tools relate to expenses: `darwinbox_add_expense_report_comment` and `darwinbox_add_unlinked_expenses_to_report`. For goals there is `darwinbox_add_edit_goals`, and for employee search there is `darwinbox_active_employee_search`. As with the server's other tools, you get them only if your organization has enabled the relevant modules and tool visibility for you. They run as the signed-in user under existing Darwinbox role permissions, and Claude asks for confirmation on write actions before anything is filed.